"Which of these eighty companies should I call this week?" asks Dmitri, a business development rep whose territory is larger than his calendar allows. A static directory tells him who exists but says nothing about timing.

The ZoomInfo connector for Claude surfaces four kinds of time-sensitive information: buying intent signals, funding events, hiring trends and executive-change scoops. An intent signal is an indication that a company may be looking to buy, and an executive-change scoop is a report of a change in leadership. ZoomInfo's marketplace listing presents these as a way to "know which accounts are in market right now", and that claim is ZoomInfo's. Dmitri can ask Claude about these signals for his accounts through the connector, whose tool list includes `search_intent_signals`, `search_scoops` and `enrich_company_signals`.